**Q: In my head, a prompt cache read always costs 10% of the input price. Where can I verify that, and see what batching saves?**

Both are on the Pricing page of the Claude Platform docs, https://platform.claude.com/docs/en/about-claude/pricing, whose full price list includes prompt caching rates and batch discounts.

Your 10% figure doesn't hold for every model, because the cache read price differs by model. On Claude Opus 5.5, for instance, a cache read costs 5% of the base input price: $0.20 per million tokens against $4. On Claude Fable 5.2 the rate is 2.5%. Batch API requests are 50% off. Look up the specific model you use before estimating costs.